**Q: What does LaunchNotes say it likes best about getting Claude through Amazon Bedrock?**

Tyler Davis, LaunchNotes' CEO, named access combined with control of data. In Anthropic's case study he said: "What we value most about Bedrock is the straightforward access to the Anthropic foundational models while keeping our customers' data within our control." He also described what that arrangement frees the team to do: "This means we can focus on building a great user experience while ensuring our data privacy and security are sound." LaunchNotes uses Claude in Amazon Bedrock both in its core product management platform and as the foundation of Graph, its developer productivity product.